Install removal frees a certificate authority (CA) slot on a Claude Enterprise MCP tunnel when two clusters or first hosts each use one of its two CAs. Pick the install whose CA has expired or expires first, and remove any hosts you added to it before removing the install itself. If the remaining CA needs no replacement, add the install again and stop. If it does, wait until the replacement procedure's last step is done, since a new CA would take the room that the procedure needs. A revoked CA must not be reused.